**present-retail-data in Ask Vazen: that's about formatting numbers and charts, yes? When does it apply?**

Yes, presentation is its job. `present-retail-data` is a skill included in Ask Vazen, the Claude marketplace plugin for conversational analytics on Vazen retail data. According to the plugin's listing, the skill sets how to present retail figures. It covers money, percentages, shares and counts, along with chart colours and layout, and it also covers naming where the figures came from. As for when it applies, the listing says to use it whenever an answer reports sales, space, share or shopper figures.